A sales trainer hands new hires a prospect brief and watches them stall on phrases like "top-line CAGR." She wants a rule for the wording, and she finds one in the partner-built S&P Global plugin in the GitHub repository anthropics/financial-services.

The plugin's Sales / Business Development tear sheet, a briefing for client meetings, bars investor jargon from its Company Overview. The standard in its reference file is that "A non-finance person should understand every sentence." Two substitutions show what that means in practice: the overview says "sells" rather than "monetizes", and "yearly revenue" rather than "top-line CAGR".

The trainer can apply the same test to any overview her team receives. If a new hire without finance training stumbles on a word in the description of what the company does, that word falls short of the standard and needs a plainer one.